**What does a deny do when the Inference hooks request is about an upload rather than a prompt?**

With file checks on, a Claude Enterprise organization's AI security server receives file frames, and it answers them with the usual verdict body. `{"action": "allow"}` lets the file proceed. A deny refuses that upload, which means Anthropic doesn't store the file and doesn't pass that copy to Claude.

Two limits apply. When an app reads text out of the file itself and sends it with the message, the deny might not stop that text. The explanation is also less certain to arrive: unlike on other frames, the member who uploaded the file might never see your `deny_reason`.